**Not eligible yet** has two possible causes when it appears as the decision on an Enterprise Frontier Safeguards (beta) application in Anthropic's Verification Portal: the application wasn't approved, or an approval that your company held has ended. Your next click depends on the rest of the page. When it says when you can apply again, wait until that time and use **Apply again**. When it doesn't say, use **Contact support**.